**I went looking for "Turn on usage credits" in claude.ai for our seat-based Enterprise plan and only see "Enable extra usage". Wrong page? Also, it won't let me switch it on.**

You have found the right control. The usage-credits toggle carries one of two labels, "Turn on usage credits" or "Enable extra usage", and it lives in claude.ai Organization settings at https://claude.ai/admin-settings/usage. Seat-based Claude Enterprise plans need it on as a prerequisite for the Spend Limits API, the API for setting and reading per-member spend limits. Since you can't enable it yourself, ask one of three parties for help: your primary owner, an organization owner, or your Anthropic account team. Usage-based Enterprise plans skip this step, as they don't need to set up usage credits.